Cove is a Claude-based visual workspace in which both the user and the AI can edit all content, which lets them build off each other's ideas. Its AI can make precise edits without having to re-stream a whole answer, meaning it can change part of an answer without sending the full response again. At every step, Cove also suggests many possible next steps.